After receiving a product record, `claude-opus-5-6` with adaptive thinking works out that 140 units at 45 a week last about 3 weeks. Once the supplier record arrives, it reasons that a 4-week lead time leaves a gap of about 1 week. This illustrated exchange from Anthropic's inventory tutorial takes three Claude API requests, yet they form one assistant turn. Thinking anew after every tool result inside such a turn has a name: interleaved thinking.